**Q: So the subpoena-triage skill in Anthropic's litigation-legal plugin gave me a rule citation for my subpoena. Can I assume it checked that the rule is still current and matches what my local court does?**

You can't assume that. Step 0 of the skill, its rule research step, produces the operative rule for the particular subpoena being triaged. The skill does not validate rules across jurisdictions, and it doesn't independently confirm that the rule is current or that a local variant doesn't change it. Instead it flags the rule for counsel to verify before anyone acts on it. The skill file notes that federal practice (FRCP 45), state equivalents, local rules and court-specific standing orders all change things such as objection deadlines and privilege-log requirements.